Between two and four plausible causes, ordered from most to least likely, is what Claude is instructed to offer for a broken Zoom integration once the failing layer and the missing evidence have been addressed. It is then told to point to whichever deep references under `skills/` are most relevant, and to finish with a brief verification plan by which the user confirms the fix. These instructions are steps three through five of the Zoom plugin's `/debug-zoom` workflow.